**Setting up `$.state`: three steps**

`$.state`, the reactive, session-long storage of a Claude Code mod, is set up in three steps:

1. Declare each value and its type in a TypeScript type declaration file, for example `hello-tabs/types/index.d.ts`.
2. Point the plugin manifest, `.claude-plugin/plugin.json`, at that file through its `types` field.
3. In the mod's module, define each value with a default using `atom`, read it while drawing with `read`, and write it from a callback with `update`.

The helpers `atom`, `read`, and `update` are imported from `'claude-code'`.